**Cache writes cost more than normal input and the cache expires in minutes. How can that be cheaper for an agent?**

The premium touches only a small part of each request. With prompt caching on the Claude API, a turn pays the 1.25x cache-write rate just for the content that is new. The repeated prefix, meaning everything sent on earlier turns, is billed at the cache-read rate instead of the input price. That rate differs by model, and a resend costs a tenth as much or less.

Expiry matters little in a tight loop. The default cache lifetime is 5 minutes, while an agent loop's turns are seconds apart, so most tokens get the discount on every turn.